While connecting a customer's Azure-hosted encryption key to Claude, a solutions engineer named Wei sees a slot for an application ID. He starts drafting a request for the customer to register a new app, assuming that one is always needed.

It isn't required. In the Azure `provider_config` of the Claude API's `POST /v1/organizations/external_keys`, the endpoint that creates an external key config, `client_id` is optional. It holds the Azure AD application (client) ID. Leaving it out selects Anthropic's multitenant app. Wei should provide it only if the setup uses a single-tenant app registration in the customer's directory, as in this body:

```json
{
  "provider_config": {
    "type": "azure",
    "key_name": "<key name>",
    "tenant_id": "<tenant ID>",
    "vault_uri": "https://{vault-name}.vault.azure.net",
    "client_id": "<single-tenant app client ID>"
  },
  "user_profile_id": "uprof_01SDCCSbTxrXDpWc1phhtcfK"
}
```

The `user_profile_id` binds this customer's key to the customer's user profile.